When a colleague moved teams, a tooling lead at a game studio inherited a set of custom Claude add-ons registered with Anthropic's API, with no inventory of them. He plans a Go command that prints what is registered and drops the obsolete entries.

These add-ons are skills, stored at /v1/skills. In the Anthropic Go SDK (anthropic-sdk-go), `client.Skills.List` provides the inventory: it takes `anthropic.SkillListParams`, sends GET /v1/skills, and returns `(*pagination.PageCursor[anthropic.Skill], error)`. Removal is `client.Skills.Delete`, which takes the skill ID string and `anthropic.SkillDeleteParams`, sends DELETE /v1/skills/{skill_id}, and returns `(*anthropic.DeletedSkill, error)`. The delete result is a `DeletedSkill`, a different type from the `Skill` elements in the list.

```go
page, err := client.Skills.List(ctx, anthropic.SkillListParams{})

// remove one skill
deleted, err := client.Skills.Delete(ctx, skillID, anthropic.SkillDeleteParams{})
```